Writing client code for Claude Managed Agents (beta) involves more than starting a session. A stream may need a lossless reconnect, interrupts and credentials both need handling, file mounts have pitfalls to avoid, and `processed_at` serves as a queued/processed gate. Claude receives documentation on these five subjects from the open-source `claude-api` Agent Skill, which groups them as its Managed Agents client patterns.